Flour and butter prices move weekly, so a wholesale bakery wants software that reads suppliers' online price sheets, some of them PDFs. Its developer works with Claude Models on Google Cloud (Anthropic managed) and hasn't decided between single request-and-response calls and an agent.

Either design can use the web fetch tool, which lets Claude retrieve full content from specified webpages and PDF documents. On Claude Models on Google Cloud (Anthropic managed), it is available through the Messages API and through Managed Agents, for all models.

The setup differs. With the Messages API, a `web_fetch` tool goes in the request's `tools`, carrying settings such as `max_uses`, domain lists, `citations` and `max_content_tokens`. With Managed Agents, it is on by default in the agent toolset; its entry takes domain lists without paths and `max_content_tokens`, while `max_uses`, `citations` and `cache_control` are unavailable.